Tomás, a finance analyst, is asked whether the company's Claude Enterprise seats are paying off. His slide shows only how many messages people sent, and the CFO is unimpressed. As a Claude Enterprise deployment scales, measurement should shift from activity metrics to business value, concentrating on outcomes that matter to leadership.

Two kinds of numbers come from two places. Adoption, meaning active users, department penetration and feature usage, is tracked through the Admin dashboards and API. Productivity gains, meaning hours saved and tasks augmented, are measured through periodic user surveys. Tomás should ask the Claude Enterprise administrator for the adoption figures, then survey employees at intervals about how many hours they save and how many tasks Claude helps with. His next slide can put both sets side by side.